Everyone at a small translation agency calls the office mail machine `smtp`, and internal scripts use that short name. The developer who maintains the agency's document-translation agents wonders whether to enter the nickname when setting up alert emails.

Her agents run on self-hosted Claude Managed Agents deployed with Docker Compose. On that deployment, `mail.host`, the required setting that identifies the SMTP server, should hold the full hostname. She therefore writes `smtp.example.com` instead of `smtp` in the settings file:

```yaml
mail:
  host: smtp.example.com
  from: cma-server@example.com
  recipients:
    - alerts@example.com
```

The value carries no port, and the SMTP server's certificate must match it. After restarting the server, she sends a test message (on an Arm host, `linux_amd64` becomes `linux_arm64`):

```bash
docker compose exec cma-server /opt/cma-server/bin/linux_amd64/cma-server check-mail \
  -config /etc/cma-server/config.yaml -to user@example.com
```

The command reports whether the SMTP server accepted the email.